You begin in one directory and finish in another when switching self-hosted Claude Managed Agents to a new release on Docker Compose. Note the full path of the new archive's `compose` directory and use it as `<new-directory>`. From the old Compose directory, the first line below confirms the new `.env` is present and takes the old stack down. The second line builds and starts the new stack, waiting for a healthy server:

```bash
ls "<new-directory>/.env" && docker compose down
cd "<new-directory>" && docker compose up --build -d
```

Your database is deleted if `-v` is added to `docker compose down`, so never add it.